**Single-pass self-filtering with Claude Sonnet 5**

Single-pass self-filtering means that one code-review call both finds issues and decides which to report. When Claude Sonnet 5 works this way, qualitative terms such as "important" make a poor threshold, and a concrete one is advised instead. An example:

```text
report any bugs that could cause incorrect behavior, a test failure, or a misleading result; only omit nits like pure style or naming preferences.
```

This wording spells out both sides of the line: what must be reported and what may be left out.